**Where does the data kept by Anthropic's safeguards systems end up for my Workspace? I see `internal` and assumed it always means Anthropic's servers.**

It depends on your platform. The setting is `inference_data_privacy.safeguards_storage` in the Claude API's `BetaWorkspace` object, returned when you send `efs-2026-10-01` in the `anthropic-beta` header.

A `type` of `internal` means no External Storage is used: the data goes to Anthropic's storage or, if you are on a cloud provider's platform, to that provider's storage. A `type` of `external` sends it to your organization's External Storage, the one named by `external_storage_id`. A third type, `none`, means the organization's zero data retention applies. If you changed the setting recently, the change may not have taken effect yet.